**Browser microphone pseudo-streaming with Zoom Scribe**

Browser microphone pseudo-streaming means uploading short, repeated audio chunks through the async fast-mode wrapper around Zoom Scribe. The Scribe runbook in the partner-built Zoom plugin for Claude suggests a starting chunk size of `5 seconds`, an acceptable range of `5-10 seconds`, and only `2-3` chunks in flight at once. That cadence gives incremental transcript updates without holding one long browser request open. The runbook warns against treating it as the default production solution for live transcription, and prefers `rtms` for a live-audio product or true continuous low-latency media.